**Q: How do I learn which fields a Jira Cloud project requires before I try to create an issue?**

Read `GET /rest/api/3/issue/createmeta/{projectKey}/issuetypes/{typeId}` first, as the `jira-api` skill's endpoint reference in Anthropic's anthropics/claude-tag-plugins repository advises. It lists the required and available fields for that issue type. The response is paginated with the array under `.fields`, and each entry has the shape `{key, name, required, schema, allowedValues}`.

To see which issue types the project offers, call `GET /rest/api/3/issue/createmeta/{projectKey}/issuetypes`. It is also paginated, and its array is under `.issueTypes`.

An existing issue has its own endpoint: `GET /rest/api/3/issue/{keyOrId}/editmeta` lists the fields editable on that issue, respecting screen configuration.